**One document can't serve both the pitch and the follow-up question**

Luca, a solutions consultant at an HR software firm, uses competitor information in two ways. In a first meeting he walks a prospect through slides. Later the prospect asks, "Does the other vendor support this one thing?" and he scrolls through those slides looking for a single line.

Claude Cowork can produce a file for each purpose, and the competitive comparison prompt should name both formats. Luca ends his prompt with:

```
Output a PowerPoint deck for sales and an Excel workbook with the feature-by-feature matrix.
```

The PowerPoint deck is the piece that sales presents. The Excel matrix, a workbook that compares the two products feature by feature, is the piece that he and his colleagues filter when a prospect raises one specific feature. Claude writes both files to the working folder that Luca opened to it in the Claude desktop app.